**A teammate says every cloud link for Anthropic user profiles begins at portal.anthropic.com. We want ZDR on our Bedrock account, so is he right?**

He's describing the usual route, and your case is the exception. Normally, an admin or owner of the Anthropic organization that creates your user profiles (the per-end-customer IDs on your requests) opens **Linked accounts** in the Verification Portal at `portal.anthropic.com` and starts linking the AWS account or Google Cloud project there. For an AWS account that should get zero data retention (ZDR) or Enterprise Frontier Safeguards, always start the link from AWS instead, and ask your Anthropic account team how. Get this right before anyone clicks, since you can't unlink an account yourself.